Hostinger Horizons, the Claude-powered website builder from Hostinger, delivers what its Head of Product, Dainius Kavoliunas, calls a "no code, no wait" promise. Users begin by describing their idea in their own words. Within minutes they receive a unique, fully functional website with professional copy, optimized layouts and thoughtful design. They can then iterate with the Horizons agent and, once satisfied, publish the site with a single click.